**Checking a dream's status, output and token usage (Claude API beta)**

After starting a dream, the Claude API beta's asynchronous job for reorganizing a memory store from past sessions, a caller can look up three things about it: the status, the output memory store and the token usage. All three come from a request by ID:

```
GET /v1/dreams/{dream_id}
```

This endpoint is Get a Dream. For a workspace-wide view with the most recent dream on top, GET `/v1/dreams` is the call, named List Dreams.